A synthetic rewrite, as `/claude-api build-eval` uses the term, converts one real production input for a Claude app into an eval case that is safe to store. The identifying content is replaced, while the shape and difficulty of the original stay intact. It applies when the raw input contains PII that can't sit in a repo or falls under a retention policy that forces deletion. The app's owner is shown the rewrites before they are used.